**Q: My MCP tool's input is already typed as `hour: int`. Why would Claude need anything more than that?**

A type tells Claude what kind of value an input takes, but not how to pick it. `hour: int` says only that the hour is a whole number. It doesn't say whether hours run from 1 to 12 or from 0 to 23, so for 2 p.m. Claude could send 2 or 14.

Give the input a description, and make it add information. "The hour." merely repeats the input's name, and 2 p.m. remains ambiguous. "Start hour on a 24-hour clock (2 p.m. is 14)." works: a 24-hour clock runs from 0 to 23, and the example pins 2 p.m. to 14, leaving Claude only one choice.